A bioprocess engineer is designing an import template for cell density and viability results and needs to know which headers the table should have.

The instrument-data-to-allotrope skill, in the Bio-Research plugin of Anthropic's knowledge-work-plugins repository, lists standard column sets by technique in its guide to flattening ASM (hierarchical JSON) into CSV. The set for cell counting is:

```
sample_id, viable_cell_density, viable_cell_density_unit, total_cell_count,
viability_percent, average_cell_diameter, average_cell_diameter_unit,
analyst, measurement_datetime, instrument_serial_number
```

There are ten columns. `sample_id` identifies the sample. `viable_cell_density` and `average_cell_diameter` each have a companion `_unit` column, while `total_cell_count` and `viability_percent` stand alone. The last three, `analyst`, `measurement_datetime` and `instrument_serial_number`, are metadata, and the guide repeats metadata on every row because each measurement is one row.